**Keeping a denied file out of Claude Code attachments**

File content can reach a Claude Code conversation as an attachment: an `@`-mentioned file or directory, an image path pasted or dragged into the terminal prompt, a file re-read after changing on disk, or the selection and open-file context that a connected IDE shares with a terminal session. Claude Code drops such an attachment when its named path or its resolved file is denied, though IDE context is handled on a best-effort basis. A refused `@`-mentioned file leaves nothing in the conversation, and directory listings skip the covered names. The rule that does this is a `Read` deny rule.